**Recommended production install for self-hosted Claude Managed Agents?**

Kubernetes, using the two Helm charts that belong to the release. That is Anthropic's recommendation for production deployments of self-hosted Claude Managed Agents.

The Docker Compose stack from the quickstart doesn't fill that role. It runs the server, a PostgreSQL database and the workers on a single machine, and it is intended for development only. It serves plain HTTP, publishes port 8400 on the host's loopback address `127.0.0.1` by default, and runs agent tools in containers on that host. Use Compose to try an agent and a first session, and deploy the Helm charts when you move to production.